**Spotted `harness_paths` inside `_state.json` after starting `/claude-api hillclimb`. Is that the sandbox that confines the eval runner?**

No, it feeds a change detector. `_state.json.harness_paths` lists repo-relative paths to the runner script, the grader and any other file that the eval command executes. You name those files during setup. If any of them has changed since you last ran the runner with `--approve-harness`, the runner refuses to start.

That gate only notices changes in the files it digests. The boundary itself is the session allowlist for the runner command. Treat the two as separate things: the gate tells you that a listed file differs from what you last approved, and the allowlist is the actual limit.